Someone who needs test inputs for a prompt can write them by hand or have Claude write them. With the first route, a person puts together each entry, for example a task description for an AWS coding prompt. With the second, code sends Claude a request for test cases and collects the result. Manual assembly and automatic generation are the two methods of building an evaluation dataset that Claude Academy's "Claude with Google Cloud's Vertex AI" course lists for prompt evaluation.